An IT administrator at a law firm gets a question from a partner: where on disk do the files for her current and finished engagements end up? The partner uses the ai-governance-legal plugin from Anthropic's claude-for-legal repository, with matter workspaces, one per client or engagement, turned on.

All of the plugin's matter data lives under a single directory:

```
~/.claude/plugins/config/claude-for-legal/ai-governance-legal/
├── CLAUDE.md
└── matters/
    ├── <slug>/
    └── _archived/
        └── <slug>/
```

`CLAUDE.md` at the top is the practice-level profile. Each matter has its own folder at `matters/<slug>/`, where the slug is the matter's short name, such as `vendor-xyz-nda`. Closed matters sit in `matters/_archived/<slug>/`, where they are readable but not active. The administrator can tell the partner that current work is directly under `matters/` and finished work is one level down, in `_archived/`.